**Where is the plugins lesson in "Claude Code in action"?**

*New here! I assumed that plugins would be filed under configuration in the Claude Academy course on Claude Code, but they aren't in "Configure Claude". Did the course skip them?*

They weren't skipped. "Plugins" is a lesson in "Verify and share", the last of the four teaching sections in Claude Academy's "Claude Code in action" course. That section contains two lessons: "Trust it: Verifying unsupervised runs" comes first, and "Plugins" comes second. Since "Verify and share" closes out the teaching sections, "Plugins" is the final lesson before the course quiz.